**Forecasts and analytics on treasury data from Claude**

For forecasting, a finance team querying its treasury data through Claude has two tools, `cashflow_forecast` and `forecast`. For analytics there are three: `analytics_describe_dataset`, `analytics_raw_data` and `analytics_statistics`. All five belong to the Atlar connector in the Claude marketplace, which connects Claude to live data in Atlar, described in its listing as an AI-native treasury platform for finance teams.